**Plugin MCP servers at Claude Code session startup**

Plugin-provided MCP servers, the Model Context Protocol servers bundled in Claude Code plugins, connect automatically when a session starts, provided the plugin is enabled. Two exceptions apply. A remote plugin server, meaning HTTP or SSE, that has been used before can appear in `/mcp` with the `cached` status instead. And if a stdio plugin server's connection failed less than 15 minutes earlier, Claude Code skips connecting to it.